A florist uses Claude to sort her email, but the skill that processes vendor bills is not installed. Two supplier bills arrive, and she needs to be sure they are not quietly lost.

The inbox-manager skill in Anthropic's Small Business plugin covers this case. When the skill that should receive a handoff is not installed, Claude is told to name the missing skill and keep the item, and neither to drop it nor to pretend it was handled. The skill's example message reads:

```
2 vendor bills came in (Ferguson USD 1,847, Sid Harvey USD 612). ap-processor isn't
installed, so I've left them in "needs you" with the due dates pulled out.
```

The florist can then decide whether to install `ap-processor` or handle the bills by hand. Either way nothing is lost, which is the promise that inbox-manager makes.